**`oauth_setup.py` in the Sentry triage quickstart**

`oauth_setup.py` obtains the Sentry OAuth grant for the Sentry triage quickstart (`managed-agents/sentry` in anthropics/claude-quickstarts) through a browser authorization with PKCE. It writes the access and refresh tokens straight to the Anthropic vault, so no Sentry token goes into `.env`, a command-line argument or the agent prompt. The script uses two `ant` CLI commands, the first to create the credential and the second to probe it:

```bash
ant beta:vaults:credentials create
ant beta:vaults:credentials mcp-oauth-validate
```